`stream: true` is the parameter that makes `client.messages.create()` in the Anthropic TypeScript SDK stream its response. Streaming uses Server-Sent Events (SSE). The awaited result is iterated with `for await`, and each event has a `type` that the code can inspect.

```typescript
const client = new Anthropic();

const stream = await client.messages.create({
  max_tokens: 1024,
  messages: [{ role: "user", content: "Hello, Claude" }],
  model: "claude-opus-5-6",
  stream: true
});
for await (const messageStreamEvent of stream) {
  console.log(messageStreamEvent.type);
}
```